Each new piece of generative art needs its own code and its own set of adjustments, so several parts of the viewer get rewritten every time. How many parameter controls appear, what they are named, which min, max and step values their sliders use, and whether they are sliders or inputs all depend on the artwork. So do the parameters object, the whole p5.js algorithm (setup/draw/classes) and the optional Colors section of the sidebar. The algorithmic-art skill in Anthropic's anthropics/skills repository groups these under the heading VARIABLE, as opposed to the FIXED parts of `templates/viewer.html`.